A late response from an Enterprise Frontier Safeguards (EFS) customer can go unread. During user profile deletion on Claude Platform, archiving a linked workspace detaches its bucket and can't be undone, and from then on Anthropic might not read what the customer submits. The platform avoids this by holding off on archiving until the customer has responded to, and seen the closure of, all of their open Safety Cases.